# Pair-programming transcript: the first fifteen minutes with Claude Managed Agents

*Two developers start a TypeScript project. Managed Agents lives under the SDK's `client.beta` namespace.*

**Mara:** I ran `npm install @anthropic-ai/sdk`. What do I import?

**Tomas:** The default export, `Anthropic`. From a client you reach `client.beta.environments`, `client.beta.agents` and `client.beta.sessions`.

**Mara:** I'll paste my key into the constructor.

**Tomas:** Leave the constructor empty. On a laptop, `new Anthropic()` is the better choice, because it looks for `ANTHROPIC_API_KEY`, `ANTHROPIC_AUTH_TOKEN` or an `ant auth login` profile by itself, and no key ends up hardcoded. `new Anthropic({ apiKey: "your-api-key" })` is for the case where you have to inject one particular key.

**Mara:** Next is the environment. Our agent needs package managers and MCP servers.

**Tomas:** Then give it a `name` and a `config` that pairs the `cloud` type with limited networking and both permissions switched on:

```typescript
import Anthropic from "@anthropic-ai/sdk";

const client = new Anthropic();

const environment = await client.beta.environments.create({
  name: "my-dev-env",
  config: {
    type: "cloud",
    networking: { type: "limited", allow_package_managers: true, allow_mcp_servers: true },
  },
});
console.log(environment.id);
```

**Mara:** It printed something beginning with `env_`.

**Tomas:** That's the environment ID. Keep it, since `client.beta.sessions.create` expects it in `environment_id`.

**Mara:** I've seen a cURL request for another call. Can I guess the TypeScript method from its URL?

**Tomas:** No. Neither cURL shapes nor another language's SDK tell you the TypeScript binding. For any class, method, namespace or field we haven't seen, we check the TypeScript SDK repository or the relevant docs page.